**When a newly added CA is ready for use on an MCP tunnel**

A certificate authority (CA) that an Owner just added to a Claude Enterprise MCP tunnel may not apply right away. Requests fail unless the issuing CA is active on the tunnel, so timing matters when you deploy your own server certificate. Hold off for 1 minute after the CA is added. This is the "wait before you deploy" step, which closes the procedure for adding a CA.